**Q: My understanding is that the Atlassian MCP plugin is read-only: it looks things up but can't write anything. Correct?**

No. The Atlassian MCP plugin, which connects Claude Code to Atlassian Cloud products, both reads and creates content. Its key capabilities, as given in its Claude marketplace listing, include searching and summarizing content across Jira, Compass and Confluence, and also creating issues and pages via natural language. You can therefore ask it to find and summarize existing material across those three products, and you can ask it in plain words to create a new issue or page. The plugin respects your existing Jira and Confluence permissions.